**Q: For a templated resource in the MCP Python SDK, where do I write the code that pulls the ID out of the URI? I was about to split the string myself.**

You don't need that code. A templated resource is a Model Context Protocol (MCP) resource whose URI contains parameters, and the MCP Python SDK parses those parameters automatically and passes them to your function as keyword arguments. The parameter name in the URI becomes the argument name in the function, so `{doc_id}` arrives as `doc_id`:

```python
@mcp.resource(
    "docs://documents/{doc_id}",
    mime_type="text/plain"
)
def fetch_doc(doc_id: str) -> str:
    if doc_id not in docs:
        raise ValueError(f"Doc with id {doc_id} not found")
    return docs[doc_id]
```

Here `docs` maps document IDs to contents. Name the function argument exactly as it appears between the braces.